Reversia is an e-commerce translation startup based in Paris and built on the Claude Platform. Its app is fully native to Shopify, which means merchants run all of their translation work from the Shopify admin they already use. The product covers a merchant's whole store: product descriptions, collections, blog posts, navigation, SEO (search engine optimization) metadata, and the structured data fields that power modern Shopify storefronts.